**The beginning of the agent's reply is sometimes missing from my logs. What could cause that with Claude Managed Agents?**

Check whether you open the event stream after sending the message. A session's stream delivers only the events that occur after it opens, so anything that happened earlier never arrives on it. The fix is the stream-first order: open the stream, then send while it is live. In the Python SDK:

```python
with client.beta.sessions.events.stream(session_id=session.id) as stream:
    client.beta.sessions.events.send(
        session_id=session.id,
        events=[{"type": "user.message", "content": [{"type": "text", "text": "Review the auth module"}]}],
    )
    for event in stream:
        ...  # process events
```

A stream can also fail, or end without an error before the turn is over, so reconnect until you read the status that ends the turn.